**Which endpoint does the HIPAA eligibility cover?**

`/v1/messages` is the endpoint, and it is the only one named as applicable. On calls to it, Claude can skip reasoning for a simple factual question and reason at length on a multistep problem, with no token budget set by the developer. That behavior is adaptive thinking, a Claude Platform feature that is eligible for HIPAA readiness.